**`%2e%2e%2f`, `../` and `..\\` in memory paths**

The string `%2e%2e%2f` is a URL-encoded traversal sequence, the encoded counterpart of `../`. A check that looks only for literal dots and slashes would not match it in a path like this:

```text
/memories/%2e%2e%2fsecrets.env
```

Plain forms matter as well: paths containing `../`, `..\\` or other traversal patterns should be rejected, since traversal can reach files outside the `/memories` directory. Screening for the plain and the encoded forms is part of path traversal protection for the Claude API's memory tool, where your application validates paths before it executes Claude's file commands.